A developer at a travel-booking startup has an itinerary assistant built on the Claude API. She wants to run two versions of it side by side with a stopwatch, but she has to tell her manager first what the experiment will cost.

Timing a change against the live Claude API spends real money, because the timed requests are billed. The cost can be estimated before anything runs. The estimate takes token counts from the application's logs, or from its code when no logs exist, and combines them with current Claude API pricing.

The `/claude-api latency-optimize` workflow in Claude Code does this before its first billed run. It fetches the live pricing, states the expected cost and waits for her approval. A figure labeled "estimated" is an acceptable first answer, so she doesn't need exact numbers to take a budget to her manager.